A backend engineer at a travel company builds on the Claude Developer Platform and needs to upload an itinerary-formatting instruction file from a script. Anthropic's guide to creating Skills, dated November 19, 2025, says skills (custom instructions in a SKILL.md file) are uploaded there through the Skills API, the `/v1/skills` endpoints, using a POST request with the required beta headers. Its example is:

```
curl -X POST "https://api.anthropic.com/v1/skills" \
  -H "x-api-key: $ANTHROPIC_API_KEY" \
  -H "anthropic-version: 2023-06-01" \
  -H "anthropic-beta: skills-2025-10-02" \
  -F "display_title=My Skill Name" \
  -F "files[]=@my-skill/SKILL.md;filename=my-skill/SKILL.md"
```

Three headers are sent: `x-api-key`, `anthropic-version: 2023-06-01` and the beta header `anthropic-beta: skills-2025-10-02`. Two form fields follow: `display_title` holds the title, and `files[]` attaches the SKILL.md file. She would substitute her own title and folder name.